A warehouse-planning agent on the Claude API has its long sessions summarized on the server. The developer supplied one line of guidance, "Always keep the pallet counts," expecting it to supplement the normal summary. Afterwards the counts survived, but the agent lost track of which shipments it had already scheduled.

The feature is compaction, the server-side summarize-and-continue edit, and the guidance went into its custom `instructions` string. That string replaces the default summarization prompt entirely. It is not appended to the default.

The fix is to write `instructions` as a complete summarization brief that keeps the task-critical state the default would have kept. For this agent, the string could read: "Summarize the session. Keep the planning goal, shipments already scheduled, shipments still open, decisions made so far, and all pallet counts."